# Flashcards: enabling the progress updates beta on Claude Platform

Progress updates are short notes that Claude writes between tool calls so that a person can follow an agent's work.

**Front:** Which setting makes the notes readable?
**Back:** `thinking.display` with the value `"updates"`, on the Messages API. It is in beta on select models.

**Front:** Can a Managed Agents agent use that setting?
**Back:** No. Without a `thinking` field on the agent, there is no display setting to change.

**Front:** Which beta must accompany the request?
**Back:** The beta header `thinking-display-updates-2026-08-18`.

**Front:** Where does that value go on Amazon Bedrock (bedrock-runtime)?
**Back:** Into the `anthropic_beta` array of the request body.

**Front:** Name all nine supported models.
**Back:** Claude Fable 5.2, 5.1 and 5; Claude Mythos 5.2 and 5.1; Claude Opus 5.6 and 5.5; Claude Sonnet 5.6 and 5.5.

**Front:** Which platforms offer all nine?
**Back:** The Claude API, Claude Models on Google Cloud (Anthropic managed and Google managed), Microsoft Foundry (hosted on Anthropic), and Amazon Bedrock (bedrock-runtime).

**Front:** Which two models are on every listed platform?
**Back:** Claude Opus 5.5 and Claude Sonnet 5.5.

**Front:** What does Microsoft Foundry (hosted on Azure) offer beyond that pair?
**Back:** Claude Sonnet 5.6 only.

**Front:** What does Amazon Bedrock offer beyond that pair?
**Back:** Claude Fable 5.1, Claude Mythos 5.1 and Claude Fable 5.

**Front:** What is the zero data retention status?
**Back:** Eligible, with restrictions that apply to Covered Models. The applicable endpoint is `/v1/messages` used with `thinking`.